**Three risk-lowering practices for async tools**

Async tools on the Claude Messages API deliver slow results later in a conversation, which raises exposure to prompt injection (planted text that tries to redirect Claude). Three practices help:

- Treat all tool output as untrusted.
- Say where third-party text came from.
- Escape angle brackets in third-party text.

Each one lowers the risk, and none removes it. Approvals and checks for risky steps still belong in the application's own code.